Competing with much larger venture-backed fintechs that offer higher rates calls for a rare kind of competitive advantage, and Bulbul Gupta says nonprofit small business lending needs one. Gupta hopes to find it in quicker decisions to get to yes, more underwriter time for trust-building and community outreach, and faster deployment of affordable capital. These are hopes and not reported results, voiced by Gupta as CEO of Pacific Community Ventures about its Claude underwriting co-pilot, then in early development.